**How do I manage custom emojis through the Zoom Team Chat API?**

The Chat Emoji tag of the Zoom Team Chat API has three operations, as inventoried in the `team-chat.md` reference of the Zoom plugin in the anthropics/knowledge-work-plugins repository. All paths are relative to the base URL `https://api.zoom.us/v2`.

| Method | Endpoint | Purpose | Operation ID |
|---|---|---|---|
| GET | `/chat/emoji` | List custom emojis | `listCustomEmojis` |
| POST | `/chat/emoji/files` | Add a custom emoji | `addACustomEmoji` |
| DELETE | `/chat/emoji/{fileId}` | Delete a custom emoji | `DeleteCustomEmoji` |

Adding goes to `/chat/emoji/files` rather than to `/chat/emoji`, and deleting takes a `fileId` in the path. The delete operation ID begins with a capital D, unlike the other two. Scopes are defined per operation, so check the Zoom API Hub operation page before implementing.